**`_meta.ui.visibility` set to `["app"]`**

Setting an MCP App tool's `_meta.ui.visibility` to `["app"]` tells clients not to offer the tool to the model. It is used on the tool that returns a sign-in token for a website embedded in an MCP App in Claude. Don't rely on it to keep that token secret, in any client. A client can still let the model call the tool, which can put the token in the conversation. Anyone who obtains it there can exchange it for a session until it expires.